Every quarter, a marketing manager at a furniture maker spends days pulling together a competitor briefing from spreadsheets on her laptop and the sources her company has approved. She would rather hand the whole job off and look at the result.

Claude Cowork, one of the three surfaces in Claude Desktop alongside chat and Claude Code, is meant for that kind of work. As Anthropic described it on June 22, 2026, Claude researches across approved sources, works with the files already on the device, and builds the deliverable, surfacing results when it is done.

For her briefing, the spreadsheets are the files on the device and the briefing is the deliverable. Organizations that use Claude Desktop through AWS, Google Cloud, or Microsoft Foundry grant Claude Cowork through its own policy key, so her admin decides whether she has it.